You wrote a research agent on Claude Opus 5.6 whose second search depends on what the first one returned, and now reasoning turns up after a result, several calls into the loop. Both details point to one Claude Platform feature. Result-dependent agents are a case it affects, and mid-loop reasoning is how it shows itself. It is called interleaved thinking, it belongs to adaptive thinking, and the Messages API has it on by default.